**Q: I recall the Zoom plugin's network diagnostic example probing zoom.us, with the probe duration set longer than the connection timeout. Do I have that right?**

You do. The Comprehensive Network Diagnostic Pattern example, in the probe-sdk skill of the Zoom plugin in Anthropic's knowledge-work-plugins repository, builds a config object with three fields for the Zoom Probe SDK (`@zoom/probesdk`):

```javascript
const config = {
  probeDuration: 120 * 1000,
  connectTimeout: 20 * 1000,
  domain: "zoom.us",
};
```

So `probeDuration` is `120 * 1000`, `connectTimeout` is the smaller value `20 * 1000`, and `domain` is `"zoom.us"`. The example passes this object as the third argument to `prober.startToDiagnose`, after `jsUrl` and `wasmUrl` and before the stats callback.